**Claude in Chrome: the beta compared with general availability**

Claude in Chrome is the Anthropic product in which Claude works inside the Chrome browser. A changelog entry on claude.com announced that it had left beta and become generally available, and that Claude's way of acting in the browser had changed along with the release.

| Aspect | Before the release | At general availability |
|---|---|---|
| Release status | Beta | Out of beta, generally available on every paid Claude plan |
| How browser actions proceed | Claude needed approval for each action | Claude can take actions on its own |

The second row is the change in behavior. Anthropic wrote that Claude "can now take actions on its own in the browser instead of needing approval for each one." Those actions still pass through a check. According to the same entry, a safety classifier, meaning an automated component that assesses a proposed action, validates each action before it is performed. The validation applies to every action individually and happens before the action takes place.

Availability carries two conditions. The release covers paid plans: Anthropic's phrase was "every paid plan." Inside an Enterprise organization there is a further control, because Enterprise admins decide whether Claude in Chrome is on for their organization. An employee's access there therefore depends on how the admins have set it.